**Q: Which packages and API keys does the contextual retrieval cookbook need? Just an Anthropic key?**

One key isn't enough. The Claude Cookbook guide "Enhancing RAG with contextual retrieval" (September 13, 2024) is written in Python and expects three environment variables: `ANTHROPIC_API_KEY`, `VOYAGE_API_KEY` and `COHERE_API_KEY`.

The main libraries each have a separate job:

- `anthropic` interacts with Claude.
- `voyageai` generates the embeddings.
- `cohere` handles reranking.
- `elasticsearch` provides BM25 search.

The notebook installs them, along with `pandas` and `numpy`, with this command:

```
%pip install --upgrade anthropic voyageai cohere elasticsearch pandas numpy
```